**One of my Claude Code plugins is behaving strangely and I suspect its Node packages never got installed. Is there somewhere I can check without digging through folders?**

Run `/plugin` inside a session, or `claude plugin list` in your shell. Both show a note on an enabled plugin when three things are true of its cached copy: it has a lockfile, its `package.json` lists runtime dependencies, and it has no `node_modules` directory. The note tells you which of two situations you are in. Either the automatic dependency install didn't finish, or it can't run for that plugin at all. The distinction matters because an update you start can retry an unfinished install, while a dependency the automatic install can't provide has to be installed another way, from a hook into the plugin's persistent data directory.